The early reachability audit in the Claude Security plugin's attack-surface-analysis skill checks three shapes of state-ordering gap. A state-ordering gap is a difference between the earliest state at which code processes a message and the earliest state at which the required ordering permits it. The three shapes are the missing state guard, parse before state check, and out-of-order or repeated transitions. The audit's report later counts its state-ordering findings by these shapes.